The owner of an escape room wants a chat assistant that puts team bookings on the venue calendar. Her developer currently scans Claude's reply for words like "booked" to guess whether the calendar function still has to run.

The Claude Messages API states this directly in the response's `stop_reason` field. The value `"tool_use"` means Claude has requested a tool call and is waiting for the result. The value `"end_turn"` means the content is natural language for the customer. In a single-tool exchange with `claude-opus-5-6`, the first response reads `tool_use`, and the one that follows the returned result reads `end_turn`.

With the Python SDK, where `response` is the return value of `client.messages.create`:

```python
if response.stop_reason == "tool_use":
    print("Run the tool and send back the result")
elif response.stop_reason == "end_turn":
    print("Show the text to the customer")
```